Thirty days is the window for responding when an individual asks for access, rectification, erasure, portability or restriction, or raises an objection, and a further 60 days can be added only for complex requests. These figures are the data subject rights timeline for the General Data Protection Regulation (GDPR) given by `compliance-check`, the compliance review skill in Anthropic's legal plugin for in-house teams, which does not provide legal advice.